The `pattern` field is the simple format for matching in a hookify rule, used when the rule has a single condition. In Anthropic's hookify plugin it holds a regular expression written in Python regex syntax. What the regex is tested against depends on the event: for bash events it is the command, and for file events it is `new_text`. The writing-hookify-rules skill gives this example:

```yaml
event: bash
pattern: rm\s+-rf
```